Dividing a screenshot's width and height by 28, rounding each result up and multiplying them gives its visual token count: `⌈width / 28⌉ × ⌈height / 28⌉`. A count of 4,784 or less, together with a long edge of no more than 2,576 pixels, is acceptable on high-resolution-tier Claude models. The token figure corresponds to about 3.75 megapixels, but the token limit is the number to resize against. These limits hold for Claude Opus 4.7 and the models after it, among them all models that can run `computer_toolset_20260801` for computer use.